**Saving a chat, planning and toggling skills in VS Code**

A plain-text copy of a Claude Code conversation in VS Code, either copied or saved, comes from typing `/export`. Entering plan mode, sending an opening planning prompt or viewing the plan a session already has is done with `/plan`. To turn a skill on or off, or to check where it comes from and its token estimate, click through the Slash commands dialog, which `/skills` opens. All three typed commands were added to the VS Code extension in version 2.1.280, released on September 22, 2026.